**Baseline latency for Claude models: is that the same as tokens per second?**

No, the two are different measurements. Baseline latency is the time a Claude model takes to process the prompt and generate the response, and it does not take input and output tokens per second into account. Tokens are the units in which language models count text.

Treat baseline latency as a general indication of how fast a model is. It is one of the terms you will meet when measuring Claude API performance, alongside time to first token, which covers only the wait from sending the prompt until the model generates the first token of its response.